Editing a workflow file can bring up a warning about GitHub Actions injection, and code that uses `dangerouslySetInnerHTML` or `innerHTML` can bring up an alert about cross-site scripting (XSS) risk. These two messages are example warnings from a Claude marketplace plugin that scans code before Claude's changes are applied. Its name is Security Guidance.